Sales staff at a property firm open Claude for Outlook on its first day, and each of them hits a "Need admin approval" wall as soon as Claude tries to read mail. Grace, who deployed it, is puzzled: she left `entra_sso` off, so she believed no Azure approval was involved.

The claude-for-msft-365-install plugin's consent command explains that Outlook has its own approval. Microsoft Graph consent, which covers the service that Claude for Outlook uses to read mail and calendar, is separate from the `entra_sso` consent and is required even when `entra_sso` is off. It is needed only when deploying the Outlook manifest. Without it, every user meets that wall the first time Claude tries to read mail.

Grace runs `/claude-for-msft-365-install:consent` and passes the Outlook Graph URL to a Global Admin, who opens it and clicks Accept.